Priya's extension watches a build and wants to tell the assistant about a failure right away, even while the assistant is mid-task. It also has a button, and she wants a press of it treated as her own request.

Claude Code 2.1.333 covers both in `$.prompt.submit`, the call with which a mod (plugin code that extends Claude Code) sends a prompt. With `wait: false`, the prompt enters the running turn at its next step instead of waiting for the turn to end. That suits the build failure.

For the button, the release added `consent` to `$.prompt.submit`, along with `next.origin.isByPerson`. A prompt sent in answer to the user's press, typed command or answer counts as a turn the user started, so Priya's button press fits.